An operations analyst reviewing an estate workflow wonders what Claude should pass to each helper that fetches data, and whether a trimmed list of tools would be tidier. In Anthropic's Claude for Financial Advisors plugin, the estate-and-tax-brief skill spells out the handoff to each `claude-for-financial-advisors:source-extract` subagent. Claude gives it the household identity, the one system to query, the field schema under its step heading, the time window where the read is time-bounded, and every tool name found for that system. Names go exactly as written, never a guessed prefix or the system's name, because a read calls only the tools it is given, by exactly those names. Trimming is ruled out. Where one system serves two reads, as Wealth.com serves the estate plan and the tax look-back, each read gets the whole list.